Marek runs Claude Code sessions on his company's own machines with the self-hosted runner. One session checks out two repositories that would both use a folder called `tools`, and later that session fails. He needs to know where each checkout went and where the debug log is.

Claude Code 2.1.319 changed both things. With `CLAUDE_RUNNER_CHECKOUT_PATH`, each repository in a session now gets its own folder. A folder name already taken in the session gets `-2`, `-3` and so on at the end, so the second checkout lands in `tools-2`.

The release also removed the end-of-session upload of a session's debug log. A failed session's log stays on the runner host unless `--remove-session-state` is set. Marek did not set that flag, so he looks for the log on the runner host.